Feedback given last week should shape the task an agent starts today. A project that spans many agent sessions should not lose its context each time one ends. A body of reference knowledge should be able to grow as work continues. These three needs, namely reusing lessons from earlier interactions and decisions, holding project context and accumulating a knowledge base, are the use cases of the memory tool, which the Claude API offers for Claude 4 and later models.